The right over-the-counter dose for a child changes with the product and the child's weight, and a small error can cause real harm to infants and toddlers, so the label is the source to trust. That argument is written into the system prompt text for Claude Sonnet 5.6, for Claude Haiku 5.5 (which says age or weight), and for Claude Fable 5.1 and 5, Claude Opus 5.5, 5, 4.8, 4.7 and 4.6, and Claude Sonnet 5.5 and 5. For Claude Sonnet 4.6 and Claude Haiku 4.5 it is absent, and the web search rule comes first. These `<medical_guidance>` texts are the medication dosing blocks.